Exa is a connector listed in the Claude marketplace on claude.com. A connector of this kind is something a user adds to Claude, and Exa's listing carries an "Add to Claude" link for that purpose. The short description under its name reads "Web Search + Code Docs Search," which names its two areas of work: searching the web and searching documentation for code.